# Questions and Answers: Where Anthropic Explains Its Handling of Personal Data

**Which documents describe what Anthropic does with personal data?**

Anthropic names three places. They are its Privacy Policy, its Data Processing Addendum, and the articles in its Help Center.

**Do these materials deal only with consumers?**

No. Taken together, they address two situations. In one, personal data reaches Anthropic directly from consumers. In the other, Anthropic acts as a processor for its customers, handling personal data on their behalf.

**My company is an Anthropic customer. Is there a different list of materials for us?**

Anthropic gives one list for both situations. The Privacy Policy, the Data Processing Addendum and the Help Center articles are the set it points to for data that comes from consumers and for data it handles in the processor role.

**What does Anthropic say when asked about GDPR?**

Its stated answer is that it takes a holistic view of data privacy and security. In practice, it assesses privacy laws and regulations worldwide, and it does so together with the needs of its customers.

**Is that approach limited to one law or one region?**

Anthropic describes the laws and regulations it assesses as worldwide. It gives this same answer for GDPR and for related issues, and it directs readers to the three resources above for how personal data is handled.